**Two clinical trial skills compared: Clinical Trial Protocol and Clinical Trial Forecast**

Four skills are listed as available in the Life Sciences Marketplace for Claude Code (GitHub repository anthropics/life-sciences): Clinical Trial Protocol, Scientific Problem Selection, Clinical Trial Forecast and Binder Gauntlet. Skills there are domain-specific workflows. Two of the four concern clinical trials, and their similar names hide different purposes.

| | Clinical Trial Protocol | Clinical Trial Forecast |
|---|---|---|
| Plugin ID | `clinical-trial-protocol@life-sciences` | `clinical-trial-forecast@life-sciences` |
| Task | It generates a protocol. | It estimates a probability. |
| Subject | It covers trials of medical devices or drugs. | It covers a registered clinical trial. |
| Output | It produces an FDA/NIH-compliant clinical trial protocol. | It produces the probability that the trial meets its goal, a cited report and the simulation model behind the number. |

Clinical Trial Protocol is a writing tool. A researcher turns to it to generate the protocol document for a drug trial or a device trial in a form that is FDA/NIH-compliant.

Clinical Trial Forecast answers a different question, which is how likely a trial is to reach its goal. It applies to trials that are registered, and the estimate does not arrive alone: the skill also hands over a report with citations and the simulation model that lies behind the figure. According to the marketplace README, Clinical Trial Forecast runs in Claude Science, and the skill has its own README at `clinical-trial-forecast/README.md` in the repository.